Seeing memory files vanish from a self-hosted Claude Managed Agents host (beta) after a session does not mean the memories were lost. The memories stay in the memory store, and what disappeared was a local copy. A self-hosted worker sets up that copy upon claiming a session, then removes it once it is done with the session or once it receives a graceful stop. The folders with this lifecycle are the per-store memory directories at `/mnt/memory/<store>/`.